# A file-by-file tour of the Eval-Driven Agent Development repository folder

The `eval-driven-agent-development` folder in Anthropic's cwc-workshops repository holds a workshop that evaluates a Claude Managed Agent producing slide decks in pptx format. Its files fall into three groups: definitions, code, and data.

| Path | Role |
|---|---|
| `resources/workshop-pptx.environment.yaml` | Cloud environment definition |
| `resources/agents/00-naive.agent.yaml` | Baseline agent, with 01–04 for each round |
| `src/create-slides.ts` | Starts a Claude Managed Agents session and downloads the pptx |
| `src/render.ts` | Converts pptx to JPGs via local Docker |
| `src/parse-pptx.ts` | Turns a pptx into structural metrics |
| `src/graders.ts` | Declarative grader definitions, the eval rubric |
| `src/eval-runner.ts` | Harness that runs every grader on every task |
| `tasks.json` | The 5 task prompts forming the test set |
| `runs/` | Per-task outputs |

Two pairs of files are easy to confuse. Both `render.ts` and `parse-pptx.ts` take a pptx as input, but they produce different things: the first yields one JPG per slide, invoked with `npm run render -- technology` for the `technology` task, and the second yields structural metrics. Similarly, `graders.ts` and `eval-runner.ts` both belong to the eval, yet `graders.ts` states the rubric while `eval-runner.ts` applies it across the tasks.

The numbering under `resources/agents/` reflects how the workshop proceeds. File 00 is the naive baseline agent, and files 01 to 04 each define the agent for one round of iteration.